**The "Building on the Claude Platform" webinar**

"Building on the Claude Platform" is an Anthropic webinar that walks through two multimodel patterns, the advisor and the orchestrator. Multimodel means that a second model joins the workload, and these two are the shapes in which Anthropic measured a second model for its cost and intelligence guide. Such architectures are tradeoff levers, exchanging cost for intelligence, and Anthropic describes them as narrower than prompt caching. The webinar's address is https://www.anthropic.com/webinars/building-on-the-claude-platform-claude-fable-5-and-model-orchestration-patterns.